**Writing a Dockerfile for a PHP service that talks to Claude. What Composer package do I need, and which PHP base image is new enough?**

Choose an image with PHP 8.1.0 or higher, since that is the minimum version the Anthropic PHP SDK supports. The package is named `anthropic-ai/sdk`, and the install command adds Guzzle 7 alongside it:

```bash
composer require "anthropic-ai/sdk" "guzzlehttp/guzzle:^7"
```

Guzzle is there as the HTTP client. The SDK sends requests through PSR-18, the PHP standard interface for HTTP clients, and detects an installed client automatically. Guzzle is the recommended choice because the SDK configures it for streaming without extra setup on your side.